**Questions and answers: keys, tool names and tool errors in a Python MCP client**

These answers concern a Python client for the Model Context Protocol (MCP), such as the tutorial chatbot that connects Claude to the tools of an MCP server.

*Where should the Anthropic API key go?*
Store it in a `.env` file, and keep that file out of Git:

```bash
echo "ANTHROPIC_API_KEY=your-api-key-goes-here" > .env
echo ".env" >> .gitignore
```

The tutorial client reads the file with `load_dotenv()`.

*Is protecting the key the only security practice?*
No. Two more are recommended alongside it: validate the responses that come from the server, and be cautious with tool permissions.

*May a client check the names of the tools that a server offers?*
Yes. MCP specifies a format for tool names, and a client can validate names against it. The rule has a second half: when a name conforms to the format, the client's validation should let it pass.

*The tutorial client shows `Tool execution failed`. What is the first thing to look at?*
Look at the environment. Verify that every environment variable that the tool requires has been set.

*What about `Timeout error`?*
Consider giving the MCP `Client`, the class imported with `from mcp import Client`, a higher value for `read_timeout_seconds`.

*Are those two errors fixed in the same place?*
They are not. The remedy for `Tool execution failed` lies in the variables that the tool depends on, while the remedy for `Timeout error` is a setting on the `Client`.